"AI Fluency: Framework & Foundations" on Claude Academy is open to people who are new to Claude, Anthropic's AI assistant. Each exercise in the course comes with clear guidance to help learners get started. A newcomer can create a free account at claude.ai and then follow the guidance supplied with every exercise.